`from anthropic import AnthropicAWS` brings in the Python client class for Claude Platform on AWS, which is Anthropic-operated access to Claude through AWS infrastructure. The install command that precedes it is `pip install -U "anthropic[aws]"`. Constructed without arguments, the client reads its region and workspace ID from the environment (`AWS_REGION` and `ANTHROPIC_AWS_WORKSPACE_ID`), and neither has a default fallback. It then serves ordinary Messages calls with bare model IDs:

```python
from anthropic import AnthropicAWS

client = AnthropicAWS()
client.messages.create(
    model="claude-opus-5-6",
    max_tokens=1024,
    messages=[{"role": "user", "content": "Hello"}],
)
```